**Archiving a project while work is running**

A construction estimator tidied his project list and archived a finished bid. A task in that project was still compiling cost figures, and it halted. He can open the task but can't continue it.

This follows from Claude Desktop v20.12914.0 (2026-12-31), which changed archived projects in third-party (3P) deployments where the setting `projectCoordinatorEnabled` is on. Archiving a project stops its running work. Users can still read the project's chats and tasks, but they have to unarchive the project to go on with them. The same holds for projects archived earlier.

To finish the figures, the estimator unarchives the bid project and goes on with the task. If he only needs to look up last year's numbers in an older archived project, he can read them without unarchiving.